Omitting `thinking` and turning effort down is the substitute for disabled thinking on a model that thinks every time. In a Claude API request, the resulting fields can be as small as this:

```json
{
  "output_config": {"effort": "low"}
}
```

No `thinking` key appears, so there is no `"disabled"` type for the API to reject with a 400 `invalid_request_error`. Claude Mythos Preview needs this approach, since it always thinks and its thinking cannot be disabled.